The `extract_numbers.py` script, used by the ib-check-deck skill in Anthropic's Pitch Agent plugin, does three things to the text of a pitch deck. It normalizes units, so $500M, $500MM and $500,000,000 count as the same number. It categorizes values, for example as revenue, EBITDA, multiples or margins. It flags cases where one metric category shows conflicting values on different slides. The skill calls this "the part most likely to catch something a human missed on the fifth read-through."

```bash
python scripts/extract_numbers.py /tmp/deck_content.md --check
```